`KJUR.jws.JWS.sign`, imported through the `jsrsasign` library, signs the Video SDK JWT in the Next.js API route example of the Zoom plugin's `ui-toolkit/web` skill. It receives the algorithm `'HS256'`, the stringified header, the stringified payload object `oPayload` and the secret. The route reads its credentials from the environment variables `ZOOM_VIDEO_SDK_KEY` and `ZOOM_VIDEO_SDK_SECRET`, and responds with `{ signature }`.

```typescript
import { KJUR } from 'jsrsasign';

const oHeader = { alg: 'HS256', typ: 'JWT' };

const signature = KJUR.jws.JWS.sign(
  'HS256',
  JSON.stringify(oHeader),
  JSON.stringify(oPayload),
  ZOOM_VIDEO_SDK_SECRET
);
```